`x-mcp-header` is an annotation that a property schema may carry inside the `inputSchema` of a Model Context Protocol (MCP) `Tool`, where `inputSchema` is the JSON Schema defining the tool's parameters. In the 2026-07-28 schema, it mirrors that argument's value into an HTTP header on the Streamable HTTP transport. The rules for validity and extraction are set by the Streamable HTTP transport specification, and use of the annotation is subject to them.